Code that reads the first item of `content` in a Claude API response and expects the answer can find something else there. Whenever Claude thinks, `text` and `tool_use` blocks are preceded by thinking blocks. A parser can't assume a fixed number, since zero, one, or a consecutive run of several are all possible, and server tools can add more after a tool result within that response. What a given thinking block contains is either one progress update or reasoning.